For Enterprise Frontier Safeguards (EFS) on Amazon Bedrock (beta), the step that makes the feature live is connecting an Amazon S3 bucket that belongs to your organization. Bedrock can display EFS as `enabled` before that connection exists. In that interval, copies of your prompts and responses are stored by Bedrock in storage that AWS manages, an arrangement that does not count as EFS.